**One codebase, two places it runs**

A slide-generating job that calls the Claude API might run on an engineer's own machine during development and in a CI pipeline afterwards. Those two settings call for different authentication. On the engineer's machine, the recommended approach is signing in with Anthropic's `ant` CLI:

```bash
ant auth login
```

In the CI pipeline, and likewise on a server with an identity provider, the method to set up in its place is Workload Identity Federation.